A data team at a weather-forecast service has helper instructions that tell an agent to look in `/workspace/repo`. Their GitHub project is named `forecast-pipeline`, and the agent finds nothing at the path that the instructions mention.

The cause is the default clone location. In Claude Managed Agents (beta), a `github_repository` session resource clones into `/workspace/<repo-name>` unless told otherwise, so this code landed in `/workspace/forecast-pipeline`. The optional `mount_path` field picks a different directory, which sits under `/workspace`. Using the Python SDK:

```python
session = client.beta.sessions.create(
    agent=agent.id,
    environment_id=environment.id,
    resources=[
        {
            "type": "github_repository",
            "url": "https://github.com/org/forecast-pipeline",
            "mount_path": "/workspace/repo",
            "authorization_token": "ghp_your_github_token",
        },
    ],
)
```

With this entry the clone matches the team's instructions. They could equally drop `mount_path` and update the instructions to the default path. The field is `mountPath` in Java and PHP, and `MountPath` in C# and Go.